A Zoom Team Chat bot gets the words typed after a slash command in a payload field of the webhook that Zoom POSTs to its Bot Endpoint URL. If someone enters "/weather San Francisco", the value that arrives is "San Francisco", without the command itself, and the field carrying it is `payload.cmd`. In this illustrative flow from the Webhook Architecture guide of the Zoom plugin for Claude, the server next queries a weather API and replies with a chatbot message holding the weather data.